Weeks ago, a product manager at a publishing house brought her old sessions into the company's Claude Desktop install. Today she opens one of them to pick up a half-finished launch plan, and the app wants a confirmation before Claude goes on. She wonders whether the import went wrong.

The import is fine. In third-party (3P) deployments, history import is governed by the `claudeAiImport` settings, and Claude Desktop v1.30096.1 (2026-08-13) changed how imported sessions resume. An imported session asks the user to confirm once, with Trust and resume, before Claude continues it for the first time. The change also applied to sessions imported before that update, which is why her weeks-old import shows the prompt.

She chooses Trust and resume, and Claude continues the launch plan. That session needs the confirmation only once.